A client reading rows from the Snowflake SQL API v2 receives strings even for numbers and booleans: 42 arrives as `"42"`, true as `"true"`, and binary content as hex. Semi-structured `variant`, `object` and `array` values need a second parse, for example one more `jq` pass, because they are JSON held inside a string. Only SQL NULL differs, arriving as JSON `null` unless `nullable=false` turns it into `"null"`. The snowflake-api skill's reference in Anthropic's claude-tag-plugins repository gives these as the encodings of `data[]` cells.